**`custom-security-scan-instructions` in the Claude Code Security Reviewer Action**

`custom-security-scan-instructions` is an input of the Claude Code Security Reviewer, the GitHub Action in the anthropics/claude-code-security-review repository that uses Claude to analyze code changes for security vulnerabilities. The input supplies custom security scan instructions, which add organization-specific vulnerability categories to the categories that Claude checks during the security audit. Its value is the path to a text file that holds those extra categories.

```yaml
- uses: anthropics/claude-code-security-review@main
  with:
    custom-security-scan-instructions: .github/custom-security-categories.txt
```